Drafting an RFP response as a group may call for pricing data or other sensitive sources that the whole Slack channel has not been provisioned for. Anthropic offers this as closely supervised work that fits a channel where Claude uses only members' own connectors. One caution remains: every member can see whatever Claude posts there. The setup is a personal-connectors-only channel in Claude Tag (beta).